Teams leaving Claude Sonnet 4.6 for Claude Sonnet 5.6 should expect thinking in every Messages API request, including requests that never ask for it; this is the biggest change. Three kinds of settings return errors on Claude Sonnet 5.6: thinking budgets, sampling parameters (`temperature`, `top_p` and `top_k`), and forced tool use (a tool choice of `any` or `tool`). On cost, Claude Sonnet 5.6 charges less per token than Claude Sonnet 4.6, but identical text produces about 30 percent more tokens.